**Worked example: planning an "edit my message" button for a writing app**

Priya is building a drafting tool on Claude Sonnet 5.6 (`claude-sonnet-5-6`) through the Claude API. She prototyped her ideas by chatting on claude.ai, and three questions came up as she turned the prototype into an application.

**First, the edit button.** Users would be able to reword a message from several turns back and then carry on. Her backend stores the model's full responses, including thinking blocks (the portions that contain the model's thinking), and resends them with every new turn. Adaptive thinking, where the model chooses how much to think, is always on for Claude Sonnet 5.6. That combination carries a risk: altering earlier turns can produce a 400 error when thinking blocks are passed back to the API. Priya postpones the feature until she has read the preserved thinking guide, which explains why this happens: https://platform.claude.com/docs/en/build-with-claude/preserved-thinking.

**Second, the instructions behind her prototype.** Before writing her own system prompt, meaning the standing instructions her app gives the model, she wants to know what was in effect during her claude.ai chats. Anthropic publishes the system prompt used by Claude Sonnet 5.6 on claude.ai and the Claude apps in its release notes, so she opens https://platform.claude.com/docs/en/release-notes/system-prompts/claude-sonnet-5-6.

**Third, a question from her co-founder,** who is curious about how the model was tested for safety before launch. Priya sends him the system card, the document in which the safety evaluations and deployment decisions for Claude Sonnet 5.6 are recorded: https://www.anthropic.com/document/claude-opus-5-6-sonnet-5-6-system-card.

Her revised plan ships the drafting tool first, without editing of past messages, and lists the edit button as a follow-up task that depends on the preserved thinking reading.